A furniture marketplace wants fresh descriptions for its entire back catalogue, and nobody needs them the same minute. The developer's first design opens one Claude request per item and holds each connection until the text comes back.

Claude's batch API suits this job, with one change to the design: batch results are obtained by polling, which means checking back repeatedly. The program therefore splits in two. The first part builds the requests in the batch request format and submits them. The second part polls for the results and writes the descriptions to the catalogue once it has them.

The batch endpoints, the request format and the polling procedure are documented at `https://platform.claude.com/docs/en/build-with-claude/batch-processing.md`. The developer takes the exact request shape from that page before writing the submission code.